The credentials that a self-hosted Claude Managed Agents server accepts fall into three kinds. A credential may be one that you set or created, one that your identity provider issued, or one that the server generated itself. An example of the third kind is the token that the server hands a worker (a program that runs the agent's tools in a sandbox) with each piece of work. Anthropic issues none of these credentials and holds none of them.